Copy editors at a regional newspaper check single sentences with an assistant that carries the entire house style guide in each Claude API prompt. A question about hyphenating ages uses one entry out of hundreds.

A large reference document in every prompt can move behind a tool or a skill, so that a call brings in only the section it needs. The saving comes from calls that use a section instead of the whole text.

Two conditions argue against the move. One is that each call needs most of the document, as a full-article style pass might. The other is that the eval shows misses on cases hinging on rules the model has to go looking for, such as an obscure exception on place names. The developer makes this one change, re-runs the eval, and reverts if accuracy falls.